Before an offer goes out, HR/Total Rewards has to be involved; before the first hire, tax counsel always has to be; before the first paycheck, Finance/Payroll has to be. A fourth function, outside counsel, is marked "required — do not skip." These four triggers determine when each group enters an international hiring project under the international-expansion skill, which is part of the employment-legal plugin in Anthropic's claude-for-legal repository on GitHub.